**Lab notebook: packaging my deployment conventions as an Agent Skill**

*Goal.* I keep retyping my deployment rules into prompts. Agent Skills on the Claude API are folders of instructions, scripts and resources, and individuals use them for deployment or code generation conventions, custom document templates and specialized data pipelines. My case fits.

*Entry 1, naming.* My first idea for the `SKILL.md` frontmatter was `name: Claude_Deploy`. It breaks three rules: capitals are out, underscores are out, and `claude` is reserved (as is `anthropic`). Allowed are lowercase letters, numbers and hyphens, 64 characters at most. I chose `deploy-conventions`. The `description` has to be non-empty and within 1,024 characters, and neither field may hold XML tags.

*Entry 2, upload and use (Python SDK).*

```python
import anthropic
from anthropic.lib import files_from_dir

client = anthropic.Anthropic()
skill = client.skills.create(files=files_from_dir("/path/to/deploy_skill"))

response = client.messages.create(
    model="claude-opus-5-6",
    max_tokens=4096,
    container={
        "skills": [{"type": "custom", "skill_id": skill.id, "version": "latest"}]
    },
    messages=[{"role": "user", "content": "Write a deployment script my usual way"}],
    tools=[{"type": "code_execution_20250825", "name": "code_execution"}],
)
```

Creating comes first, since the second call needs the ID that the first returns.

*Entry 3, invocation.* My message never names the Skill. `claude-opus-5-6` receives the name and description of each listed Skill in the system prompt, uses a Skill automatically when it is relevant, and loads the full instructions only when needed.

*Entry 4, paths.* The files are copied into the code execution container at `/skills/deploy-conventions/`. The directory comes from the `SKILL.md` `name`, and the `skill_01...` ID plays no part in it. An Anthropic Skill such as `pptx` would sit at `/skills/pptx/`.